Three amounts, $10,000, $50,000 and $100,000, illustrate when a reconciliation difference might move up for review. Above $10,000 a single item is reviewed by a supervisor, above $50,000 a single item is reviewed by the controller, and above $100,000 the combined total of reconciling items is reviewed by the controller. They are examples only, to be replaced by triggers based on an organization's materiality level and risk appetite, according to the reconciliation skill in Anthropic's finance plugin, where they appear.